Claude Startup Webinars is a webinar series listed among the Claude Resources on claude.com. It is made up of live sessions held once a month for members of Claude Startups. In each one, the Anthropic team and partners take a single topic that startups are working through and go deep on it. The subjects range from evals to keeping costs in check.